**Decision guide: fix, dismiss or reply to a Code Review finding**

Code Review, the managed service in which Claude reviews GitHub pull requests, posts findings as inline comments, each with its own thread. A finding is cleared by resolving its thread or by pushing a fix. Choose your response by what you think of the finding.

**You agree that it's a problem.** Change the code and push. The next review of the pull request resolves the earlier thread once it judges the issue fixed. Check one thing first: if PR Steward is on the pull request, it can push its own fix for an Important finding (a bug that should be fixed before merging). Pull the branch before you begin.

**You want it out of the way without a code change.** Dismiss it by resolving the thread yourself on GitHub. This has a limit: on a pull request with a **Claude Approvals** check, that check may not count a resolve made by you.

**You disagree, or Claude is missing context.** Reply to the comment. Your reply doesn't close anything, and the thread remains open. The next review reads the replies on its earlier findings, and it can then resolve the thread or answer with one follow-up reply.

**You've seen this kind of finding repeatedly.** Ask a maintainer to add a rule to the repository's `REVIEW.md` file.

| Action | Thread afterward |
| - | - |
| Push a fix | Resolved by the next review, if it judges the issue fixed |
| Resolve on GitHub | Resolved, though Claude Approvals may not count it |
| Reply | Open |